**`anthropic-version` and `anthropic-beta` on List Memories (Amazon Bedrock)**

`anthropic-version` and `anthropic-beta` are the two optional headers accepted by List Memories, an endpoint of the Claude API beta on Amazon Bedrock that lists the memories in a memory store. The first is a string, and the second is an array of beta names (`AnthropicBeta`). The example request sends these values:

```
anthropic-version: 2026-10-21
anthropic-beta: managed-agents-2026-04-01
```